Creating a review spreadsheet from Python takes two Google Sheets API calls in the corporate-legal plugin's approach: `sheets.spreadsheets().create()` makes the spreadsheet and `batchUpdate` handles its formatting. These calls are an option only if the user has already set up `gcloud auth application-default login --enable-gdrive-access` and the `google-api-python-client` Python package is available. Anthropic's tabular-review skill, in the claude-for-legal repository, calls this route "Google Sheets API via ADC" (application-default credentials) and ranks it after a write-capable Google Sheets MCP connection.